A plumber finishing a job needs to give one customer proof of payment and send another a price for next week's work. He would rather describe the details in a few sentences than lay out a document by hand.

The Basic Docs plugin on the Claude marketplace has a component called basicdocs-documents that makes these from what the person says in the chat. Its listing names six kinds of document: an invoice, a receipt, an estimate, a timesheet, a résumé or a cover letter. The result is a PDF made on basicdocs.app, which the person checks and downloads. The plumber tells Claude the details for the receipt and for the estimate, reads over each PDF to confirm it matches what he said, and downloads both for his customers.